`/claude-api preserved-thinking-migration`, the `claude-api` skill subcommand in Claude Code that checks for edits invalidating `thinking` blocks, sends test requests and replays of your sessions. These are real Messages API requests, billed at the model's normal rates. Before sending them, the skill states the cost and asks for your approval. Every replay requests only a few output tokens and sets `tool_choice` to `none`, which means no tool runs.